Elena's infrastructure scripts read AWS keys from environment variables with team-specific names. She runs them through Claude Code with the Bash sandbox on, and some of them make streaming or presigned AWS requests. She needs the oddly named variables treated as one credential and wants control over those request types.

Claude Code provides two sandbox keys for AWS credentials. `sandbox.credentials.awsPairs` links custom-named AWS key variables into one credential for re-signing. `sandbox.credentials.sigv4` chooses whether streaming, presigned or SigV4A AWS requests fail or pass through.

Only user settings (`~/.claude/settings.json`) and managed settings (what an organization deploys) can hold these keys. The project file `.claude/settings.json` and the local file `.claude/settings.local.json` are outside their scope. The sandbox itself runs on macOS, Linux and WSL2.